Every kill, purchase and respawn in an esports match lands in an event log, and a coaching app hands the whole log to Claude just to learn how often one player died.

Large results that can be filtered, aggregated or summarized first are where programmatic tool calling pays off. Claude writes code that calls your tool in a code execution container, and only the final output reaches its context:

```python
log_text = await fetch_match_log({"match_id": "m-42"})
deaths = [line for line in log_text.splitlines() if "DEATH" in line]
print(f"Found {len(deaths)} deaths")
```

The app's opening question, "when is my next match?", is the opposite case. With a small number of calls and small responses, especially on a conversation's first turn, container and script overhead can exceed the savings. On the Claude API, the feature requires code execution tool version `code_execution_20260120` or later and a supporting model such as `claude-sonnet-5-6`.